Perseus Vault, a memory plugin in the Claude marketplace, ships as a single Rust binary that has a SQLite database embedded in it. Running it does not call for Docker, for Postgres or for a cloud service. The plugin's listing characterizes the design as local-first and states that it has zero cloud dependencies.